"41 of the 300 contracts have one," says the agent, and several events preceded that reply in this Claude Managed Agents (beta) example about change-of-control clauses. Just before it, `workflow_run.status_ended` reported `completed` for the workflow run, the execution of the agent's program. Earlier came phase events and `session.thread_created` events, and before those `workflow_run.status_running`. The start was `workflow_run.created`, listing "Read the contracts" and "Reconcile the findings". The event that follows the reply is `session.status_idle` with `end_turn`.